The author of a podcast research tool wrote a Python function that walks through every outgoing Claude request, finds the final piece of content, and stamps a reuse marker on it. The function needs fixing whenever the request layout changes.

Automatic prompt caching in the Claude API makes that function unnecessary. No content block has to be annotated. Passing `cache_control={"type": "ephemeral"}` once, at the top level of `client.messages.create`, tells the API to cache the last cacheable block in the request.

```python
import anthropic

client = anthropic.Anthropic()
response = client.messages.create(
    model="claude-opus-5-6",
    max_tokens=16000,
    cache_control={"type": "ephemeral"},
    system=episode_transcripts,
    messages=[{"role": "user", "content": "List the books the guests mentioned"}]
)
```

This is the recommended form of caching. Marking individual blocks by hand remains available for fine-grained control. Because the cache matches on the request prefix, a one-byte edit anywhere in that prefix invalidates the content after it.